Fixed effort per session is a measurement rule for Claude cost experiments: a session whose cost is being recorded keeps one effort level from start to finish. On the Messages API, changing top-level effort mid-conversation can invalidate all or part of the prompt cache. If effort moves inside a measured session, the cost of that invalidation lands in the numbers for the effort arm, the branch of the experiment that tests an effort level.